**Cloudflare's role in MCP tunnels on Claude Platform**

Cloudflare supplies the outbound transport for MCP tunnels on Claude Platform and acts as a subprocessor for the research preview. It cannot read Model Context Protocol (MCP) request or response payloads. It does receive four kinds of connection metadata:

- the egress IP address of the host running cloudflared, its open-source tunnel connector
- a cloudflared host fingerprint
- connection timing and byte-volume
- the `*.tunnel.anthropic.com` subdomain assigned to your tunnel

Anthropic's agreement with Cloudflare restricts how Cloudflare uses this telemetry.